**Q: First time using Claude Cowork. What would a good prompt for organizing SOC 2 documents look like?**

Say what to do with the files, then give the scope and period. With your audit folder shared in the Claude desktop app, try:

```
I have 100+ documents for our upcoming SOC 2 audit in this folder.
I need to organize them before the auditors arrive:

- Rename files with clear titles showing document type, effective date,
  and which control area they cover
- Group by control category (Access Control, Change Management,
  Incident Response, etc.)
- Flag any control areas where we seem to have gaps in documentation

Our audit scope covers security, availability, and confidentiality.
The audit period is January through December 2024.
```

Replace the scope and dates with your own. Claude Cowork categorizes the documents against the scope you state.